The size limit for Inference hooks file checks (beta, Claude Enterprise) marks the point above which a covered claude.ai upload isn't checked. For such a file, the AI security server receives no file frame, which is the request that describes an upload. Anthropic refuses the file by default. There are three exceptions in which Anthropic doesn't refuse it: in shadow mode, outside the rollout percentage, and under the **Allow with no check** setting.